**How to use the August 2026 organization controls in Claude Code**

These steps are for administrators who configure Claude Code for a team. Confirm the installed version first:

```
claude --version
```

1. **Curate the model list.** Claude Code 2.1.243 (August 25, 2026) added the `modelPicker` setting. It supplies the `/model` picker with an ordered, labeled list of models. Any id spelling works, Vertex and Bedrock ids included, and the list either is appended to the built-in lineup or replaces it.

2. **Show contracted prices.** The same release added `modelPricing`, which is a managed setting. With it, `/cost`, the status line and telemetry cost figures use the organization's contracted per-model rates and discount multiplier in place of list price.

3. **Give members a way in without API keys.** Also in 2.1.243, `/login` → Anthropic Console gained a keyless option named "Sign in with your Console account". It was marked as recommended and sits beside the option to create an API key, so organizations that don't allow API keys can still sign in.

4. **Check which managed source won.** Run `/status` on a member's machine. Version 2.1.243 added a `Skipped sources` line there. It names managed settings sources, such as `managed-settings.json`, that are present but not applied because a managed source with higher precedence is active.

5. **Tell members when the consent prompt appears.** Claude Code 2.1.246, released the same day, changed `claude install` and `claude update` so that they stopped asking for managed-settings consent in the middle of the command. A pending prompt was deferred to the next interactive session, which is where members should look for it.